**No API error at all, my terminal just closed during `terraform apply`. Is that safer than a failed create with the Anthropic Terraform provider?**

It carries the same risk. An interrupted apply can leave you where a server error or a dropped connection would: the object might exist on Anthropic's side while Terraform state knows nothing about it.

Handle it the same way. For each resource that the `anthropics/anthropic` provider was creating when the apply stopped, check whether the object exists. Import any that you find with an `import` block, so that state matches reality. If you go straight to another apply instead, it can create a second copy of the object or fail.